The error event is the Claude API's substitute for an error status on a streaming request that has already begun. A response has one HTTP status, and a stream's 200 goes out when streaming starts. A failure that comes later is therefore written into the stream itself as an error event. The Claude API SDKs don't retry a request that ends in an error event, so the error passes to the application, and the application decides what happens next.